**Which of three currency rules wins?**

Quotes from a freight-pricing assistant start in US dollars, as its top-level `system` field says. The account later moves to euros, then to pounds, and the developer wonders whether the older rules must be deleted first.

They can stay. In the Claude Messages API, on supported models such as `claude-opus-5-6`, a mid-conversation system message (a `"role": "system"` entry inside `messages`) overrides the top-level `system` field for the turns after it when the two conflict. Between two conflicting system messages, the later one wins.

```json
[
  { "role": "user", "content": "Quote Rotterdam to Lagos." },
  { "role": "system", "content": "Quotes are now in euros." },
  { "role": "assistant", "content": "The estimate is 2,100 euros." },
  { "role": "user", "content": "Now Felixstowe to Lagos." },
  { "role": "system", "content": "Quotes are now in pounds." }
]
```

The pound instruction has priority for the next reply. Because nothing earlier was edited, any cached prefix still matches.